The FINNY connector for Claude allows users to upload prospects to FINNY. According to the connector's marketplace listing, Claude previews the list before anything else happens and shows which rows FINNY can use and which it can't. The listing states, "Nothing is uploaded until you approve." Two of the connector's tools are named `preview_prospect_upload` and `upload_prospects`.